**A colleague told me I can use the Contract-Factory French company lookup in Claude without creating an account or paying. Is that accurate?**

That matches what the listing says. The Claude marketplace page for Contract-Factory — Sociétés & SIREN states that you can look up official data on French companies for free, and it adds: "No sign-up, no account required." The French version makes the same promise with "Aucune inscription, aucun compte requis." The data in question comes from France's National Business Register (RNE). These terms are Contract-Factory's description of its plugin on the marketplace listing.